**How sandbox mask files get left behind in Claude Code**

Sandbox mask files are 0-byte read-only placeholders at paths the Claude Code sandbox denies writes to, seen on Linux and WSL2 when sandboxing is enabled with filesystem isolation on. A session leaves one behind in two situations. The first is where the session was killed. The second is where it exited while a sandboxed command was still running. `claude doctor` gives both causes in the `Fix:` text of its `Sandbox mask files left behind at write-deny paths` warning.